Farah is piloting Claude with Outlook for her nonprofit's fundraising team. She selects **Add** next to Microsoft 365 in Claude Desktop, the browser opens, and Microsoft answers with `AADSTS50011`, a redirect mismatch.

During setup of the remote Microsoft 365 connector for Claude Desktop on 3P, this error points to the app registration that her organization created in its own Microsoft Entra tenant. It has two possible causes. The first is a redirect URI that isn't exactly this value:

```text
http://127.0.0.1/callback
```

The second is a URI that was registered under the *Web* platform instead of *Mobile and desktop applications*.

Farah re-checks the registration on both counts. She compares the URI character by character, then confirms which platform it sits under. If the text is right but it was added under *Web*, she registers it under *Mobile and desktop applications*.